**Q: When a Claude Tag source says `slack_workspace`, can I be sure the value lives on that workspace's own settings?**

Not entirely. In the Claude Tag API (beta, Claude Enterprise organizations only), a source names where a setting's value comes from, and `slack_workspace` covers two cases: the workspace itself, or settings stored on its Grid. You can rely on the ID, since `slack_workspace_id` is never `null`:

```json
{"type": "slack_workspace", "slack_workspace_id": "slws_011CZkZnWa7xPc3uJfZe5LgT"}
```

Two broader types have no ID field at all, so don't look for one. `slack_default` means that the value comes from your organization's Slack defaults, which an organization owner changes in claude.ai, and `default` means that it's the built-in default.